Claude Managed Agents, which is in beta under the header `managed-agents-2026-04-01`, caps how quickly an organization can call its endpoints. Create endpoints, such as those for agents, sessions and environments, accept 300 requests per minute. Read endpoints, such as retrieve, list and stream, accept 1,200 requests per minute. Each figure is set for the organization. These two caps are not the complete picture, because the organization's spend limits and its usage-tier rate limits also apply to the same application.